A clinic student who has just learned of an eviction court date, removal hearing, ICE check-in, cure period, protective order renewal, answer due, hearing, statute-of-limitations cutoff, or filing or notice window should not have to re-transcribe it into the deadlines skill. To spare that step, the intake output must carry a ready-to-paste block that begins:

```
/legal-clinic:deadlines --add
```

An intake with no deadline gets no block, because inventing one is prohibited. The requirement is Step 7 of the client-intake skill in the legal-clinic plugin of Anthropic's claude-for-legal repository.